**Extra request headers for an LLM gateway in front of Claude Code**

Teams that send Claude Code traffic through an LLM gateway gained five optional request headers on September 15, 2026, in version 2.1.273: `x-claude-code-request-class`, `x-claude-code-agent-type`, `x-claude-code-prev-tool-durations`, `x-claude-code-compaction` and `x-claude-code-context-compacted`. None of them was on by default, so a user had to ask for them explicitly. The way to opt in was to set `CLAUDE_CODE_GATEWAY_HINT_HEADERS=1`.